A site reliability engineer has been asked to send an extra beta header value when one Terraform lookup reads a stored document. He is unsure whether setting it on that lookup replaces the values already being sent, and whether he must repeat them.

He does not have to repeat anything. The Anthropic Terraform provider (public beta) reads a memory, a text document in a memory store, through the `anthropic_beta_bedrock_memory` data source. Its optional `betas` argument is a List of String, and the values in it are sent in the `anthropic-beta` header in addition to two other sets. One is `managed-agents-2026-04-01`, which is always sent. The other is whatever the provider's own `betas` setting holds. He lists only the extra value in the data source's `betas`, and the header carries it alongside the rest.